A bioinformatician sits at his desk feeding Claude one instruction after another, and the work stops whenever he leaves for a meeting. The Claude Academy course AI Fluency for Scientists (beta) describes this limit: in a chat the user directs every step, so the AI saves time only while the user is there. Its section "Learn to work agentically" addresses it. Working agentically means handing over a whole workflow, and the section also shows how to know whether the result can be trusted. By the end of it he would have a tested skill that does part of his work the way he would, plus an agent that reports on his field every week.